**"A result arrived." and the other answers to a wait call**

"A result arrived." is the `tool_result` content that Anthropic's Python example of async tools on the Claude Messages API sends for a `wait` call when late results, the final results of background calls, are ready. Two other texts cover calls still running and no calls at all:

```python
if late_results:
    wait_answer = "A result arrived."
elif running:
    wait_answer = f"No news. The wait ended after {held_seconds} seconds."
else:
    wait_answer = "No call is running."
```

The loop answers wait calls only after every new call in the response has started.